**Our pilot went well, so I want to drop the human reviewer. The agent uses Claude's computer use tool to key in amounts that must be exactly right. Reasonable?**

No, keep the reviewer. Anthropic's guidance for the computer use tool, which gives Claude screenshot, mouse, and keyboard control of a desktop, is that Claude should not handle tasks requiring perfect precision without human oversight. The same rule covers any task that involves sensitive user information. Amounts that have to be exactly right fall under the first case, whatever the pilot showed. A separate restriction holds with or without a reviewer: under Anthropic's Terms of Service, you must not employ computer use to violate any laws or the Acceptable Use Policy.